**Control plane and data plane in Zoom RTMS**

Zoom RTMS delivers live media from a Zoom session to a developer's own server. The RTMS connection architecture reference in the Zoom plugin, a partner-built Claude plugin in the GitHub repository anthropics/knowledge-work-plugins, describes it as a two-phase WebSocket design. The design keeps the control plane, which manages the session, apart from the data plane, which carries the content. The developer's server holds a signaling WebSocket to Zoom's Signaling Server and a media WebSocket to Zoom's Media Server.

Phase 1 is the signaling WebSocket, the control plane. It authenticates the client by validating a signature and establishing the session. It performs media server discovery by returning the media server URL in its handshake response. It also carries the commands that start and stop streaming, keeps itself alive with heartbeats, and notifies the client of events such as participants joining or leaving and sharing starting or stopping.

Phase 2 is the media WebSocket, the data plane. The actual audio, video, transcript, chat and screen share data travel over it. Its three responsibilities are media configuration, which means setting audio and video parameters such as codec, resolution and fps; media streaming, which means receiving binary media data; and heartbeats of its own.

This structure does not vary by product. The plugin's reference states that the design is identical for meetings, webinars and Video SDK sessions. Two things differ at the very start: the name of the initial webhook event and the ID field in its payload. After the connection is made, the signaling protocol and the media protocol are the same for all three products.